**PowerShell defaults that changed in Claude Code 2.1.143**

Windows users on Bedrock, Vertex or Foundry found the PowerShell tool switched on by default from May 15, 2026, with Claude Code 2.1.143. Anyone in that group who does not want it can set:

```
CLAUDE_CODE_USE_POWERSHELL_TOOL=0
```

That version also had the PowerShell tool start passing `-ExecutionPolicy Bypass`. The opt-out for the bypass is a separate variable:

```
CLAUDE_CODE_POWERSHELL_RESPECT_EXECUTION_POLICY=1
```